An alert fires at a company that builds a homework-hint app: AWS CloudTrail has logged a cluster of access-denied errors. The timing matches the moment a developer clicked **Verify** on the company's key in the Claude Console, yet the Console reported **Connected**. The on-call engineer suspects a broken policy and prepares to loosen it.

No change is needed. With customer-managed encryption keys (CMEK) on AWS KMS, every check of the key in Claude writes four access-denied errors to CloudTrail, and these are expected. Two checks leave eight entries, three leave twelve. The errors can be filtered out, which is the sensible response to the alert.

Whether the key works is shown in Claude. On Claude Platform, **Connected** means the check passed, while **Connection failed** is the signal to start troubleshooting.